**Catalog entries, ad-hoc targets and connection names in `mcpdo`**

`mcpdo` is an experimental command-line client for Model Context Protocol (MCP) servers that keeps connections open between commands. Its `connect` command accepts two kinds of target. The first is the name of an entry in the catalog, a file of saved server definitions. The second is an ad-hoc target, either an HTTP/SSE URL or a stdio command.

```bash
mcpdo connect my-server                        # default catalog
mcpdo connect my-server --config ./mcp.json    # read-only config file
mcpdo connect https://example.com/mcp          # ad-hoc HTTP/SSE
mcpdo connect node build/index.js              # ad-hoc stdio
```

The catalog works as it does for the other MCP Inspector clients. By default it lives at `~/.mcp-inspector/mcp.json`, and either the `--catalog` flag or `MCP_CATALOG_PATH` points to a different file. `mcpdo` offers no editing commands, so adding or changing an entry means editing the file directly.

An entry on disk and a live connection are separate things. `servers/list` and `servers/show <name>` read the entries from disk, whereas `connections/list` and the other `connections/*` commands describe what the daemon currently has open.

Every connection has a name, and the kind of target determines the default. A catalog connection takes the name of its entry. An ad-hoc connection takes its first token, which is `node`, `docker` or the URL itself. To choose the name of an ad-hoc connection, supply `@name` when connecting:

```bash
mcpdo connect @api https://example.com/mcp
```